`https://api.zoom.us/v2` is the base URL of the Zoom REST API, according to the `build-zoom-rest-api-app` skill in the partner-built Zoom plugin in anthropics/knowledge-work-plugins. The skill's table of regional base URLs labels this same address "Global (default)". Endpoint paths are appended to it, as in the skill's request for listing active users:

```bash
curl "https://api.zoom.us/v2/users?page_size=300&status=active" \
  -H "Authorization: Bearer ACCESS_TOKEN"
```